One hard-coded thinking configuration does not suit every Claude model, so a TypeScript helper that builds Claude API requests for several models needs two branches. If the target is Sonnet 4.6 or newer, Opus 4.6 or newer, or a Fable or Mythos model at version 5, 5.1 or 5.2, the helper sends `thinking: {type: "adaptive"}`. If the target is an older model, the helper supplies a token budget `N` and sends `thinking: {type: "enabled", budget_tokens: N}`.